Human reference is the only job a release tag has when a workflow's `uses:` line must carry a commit SHA. People can read the tag, while the workflow names the commit by its SHA and leaves the tag out. The validate-plugins action in `anthropics/claude-plugins-community` works this way, and its `RELEASING.md` puts it in two sentences: "The tag exists for human reference only. The `uses:` line takes the SHA."